# Design note: two ways to speed up an Opus 5.5 agent on the Claude API

**Context.** The agent handles several requests per conversation, most of them routine. The figures below are from the Claude Cookbook's latency tests of November 2, 2026, and may not replicate from run to run.

**Option A: keep Opus 5.5 and vary effort by turn.** Routine turns run at low effort, and a system message with empty content raises effort only for turns that need it (beta `mid-conversation-output-config-2026-07-01`). In a four-claim conversation with one hard claim, the total dropped from 17.3s at high throughout to 13.0s. Three routine claims at low saved 3.3 seconds, the conversation ended 4.3 seconds sooner, and decisions were 20/20 correct either way. This option needs a router, such as the task type or a classifier, to flag hard turns. Its gain depends on the mix of turns and has to be measured on real conversations.

**Option B: change the model.** Opus 5.5 at medium scored 98.4% with a 6.2s median (p50), an 11.8s 90th percentile (p90) and $0.0377 per task. Sonnet 5.5 at high scored 97.5% at 4.0s, 8.7s and $0.0201. At medium, cost shrank in step with size, to $0.0184 on Sonnet 5.5 (about 2x lower) and $0.0023 on Haiku 5.5 (about 16x lower), while accuracy and latency did not move so evenly.

**Risks with Haiku 5.5.** At low effort it was right on 90.4% of tasks. At high effort its p90 reached 15.7s, which was 3.9 seconds behind Opus 5.5 at medium and 7.8 seconds behind Sonnet 5.5 at low (7.9s), a setting it outscored by 2.2 points.

**Next step.** Run option A and Sonnet 5.5 at high on the agent's own eval, recording accuracy, p50 and p90.